**Artifacts and the Claude Desktop export zip file**

A Claude Desktop export zip file for Claude for Government, the file used to move your data to another computer, leaves out the artifacts that Claude made. The exception is the output files that Claude built those artifacts from, which are included. If you want to keep a design or a deck, export that design or deck first.